**An invoice parser breaks after leaving Claude Haiku 4.5**

An accounting startup extracts line items from invoices as schema-shaped JSON. The code was written for Claude Haiku 4.5 and passes its schema settings in a top-level `output_format` parameter. Pointed at Claude Sonnet 5.6 with no beta headers, the requests fail with a 400 error.

`output_format` is a deprecated parameter for structured outputs, the Claude API feature that holds a response to a schema. On Claude Sonnet 5.6, it returns a 400 error unless the request carries the `structured-outputs-2025-11-13` beta header. This breaking change concerns code coming from Claude Sonnet 4.5 or Claude Haiku 4.5.

The fix is to move the parameter's value to `output_config.format`. Some SDK languages spell the field differently:

| SDK language | Field |
| --- | --- |
| Ruby | `output_config.format_` |
| Java, PHP | `outputConfig.format` |
| C#, Go | `OutputConfig.Format` |